A recruiter has just gained access to a new AI tool at work and plans to try it on something harmless first, perhaps a made-up job posting, to see what it can do.

Anthropic's Claude Cowork Product Guide recommends the opposite: start with a real task, not a demo. It acknowledges that the instinct to test Claude Cowork on something trivial is strong, and its advice is two words long: "Resist it." The reason given is that a user learns more from one real task than from five toy ones.

For the recruiter, a real task might be a one-page brief for tomorrow's hiring meeting, built from his actual notes and Slack threads. The guide's other advice still applies to that first attempt: supply the context up front, specify the output, and read the result before acting on it.